**The ACME retail example in anthropics/commerce-agents**

Anthropic's GitHub repository anthropics/commerce-agents contains four vertical demos, and `examples/retail` is the one built around a made-up store called ACME. Two agents work over a single product catalog: one serves shoppers in a storefront, and the other serves the merchant in a portal. The example uses only the built-in components. The SDK consoles and the reference MCP servers also load this backend by default.

On the shopper's side, the storefront searches the catalog, compares products, builds plans, fills the cart and stages checkout. Its memory survives restarts, and `api/main.py` holds the file-backed memory store, `data/.memory-store.json`. The same module contains the product-detail enrichment and the route for the add-to-cart button.

Planning is illustrated by a test prompt in the example's README: two couples with no gear ask for a first car-camping list under $600. According to the README, a good answer sizes the plan to four people (one family tent, four sleeping bags, one stove, one cooler), adds up the total, states that it exceeds $600, and names what to drop or share to reach the cap.

For the merchant, the portal presents a morning digest and stages three kinds of change: restocks, listing fixes and promotions. Staged changes are applied from a preview card. The KPI trends and insight cards on the portal's overview come from `api/merchant.py`.

Identity is not specific to the retail code. Sessions come from the host code in `demo_common/` that the demos share, where a session id stands for either a demo profile or the one merchant.